**`claude purge` in Claude Code**

`claude purge` is the Claude Code command that deletes the local state held for one project: transcripts and auto memory under `projects/`, per-session `tasks/`, `debug/`, and `file-history/` entries, matching prompt lines in `history.jsonl`, and the project's entry in `~/.claude.json`. It prints the deletion plan and asks for confirmation before removing anything. When some items can't be removed, it prints `Couldn't delete` along with a list of those items. Before v2.1.288, the command was named `claude project purge`.

```bash
claude purge ~/work/my-repo
```